**`ip_allowlist_would_lock_out`**

`ip_allowlist_would_lock_out` is an HTTP status 400 error of the Claude API's beta IP Allowlist, which manages an organization's list of IP ranges. It is returned when two conditions hold together: the list is enforced, and the new list leaves out the address the request came from.

```
BetaIPAllowlistWouldLockOutErrorDetails
  current_ip: string
  error_code: "ip_allowlist_would_lock_out"
```

The string `current_ip` holds the address the request came from.